A solo general counsel has agreed with her deal team that only contracts above a certain dollar value need review, and she does not want time spent on small vendor agreements. Step 2 of the diligence-issue-extraction skill, in Anthropic's corporate-legal plugin, applies this kind of cutoff, called the materiality filter. The thresholds come from the practice `CLAUDE.md` or the deal's `deal-context.md`. The instruction is direct: "Don't review everything if the threshold says contracts >$X." For contracts, Claude is told to sort by stated value when that value appears in the filename or metadata, or else by how significant the counterparty is. It then works from the top of the list down and stops when it reaches the threshold or runs out of documents in the category.